**Q: Will my existing event parser break once some MCP calls start running as MCP Tasks? And can the agent tell users "60% done"?**

The parser needs no new event types. In Claude Managed Agents (beta) with async tools, an MCP Task, which is a long-running MCP tool call, has the same events as any other MCP tool call. Its `agent.mcp_tool_result` event comes when the call ends, and since such a call can stay open for up to 24 hours, that event may arrive much later than you're used to. The "60% done" message isn't possible from task progress: the agent can't see the progress of a running MCP Task, even if the MCP server reports it.